A cost estimate that applies one percentage to all cached input will be wrong for some Claude models, because prompt caching has three read rates relative to base input price. The 10% rate covers models such as Claude Opus 4.8. Half of that, 5%, applies to Claude Opus 5.5 and 5.6 and to Claude Sonnet 5.5 and 5.6. The lowest rate, 2.5%, belongs to Claude Fable 5.1 and 5.2 and Claude Mythos 5.1 and 5.2.